**Anthropic defines the browser tools, so presumably Anthropic also executes them and screens what comes back from the page?**

Anthropic defines the tools, but executing them is your job. Claude's browser use tool is a client toolset: your application supplies the browser and runs every call against its own browser automation. Nothing runs on Anthropic's side.

That arrangement puts two risks in front of you before deployment. First, Claude is reading live webpages, so everything a page supplies is untrusted input. Second, the actions Claude takes can have real effects, because your automation performs them on real sites. A click requested through `browser_toolset_20260801` happens on the live page once your code carries it out, so review the tool's security considerations before you deploy.